Picture an eval case for a Claude-powered app that the runner attempts three times while recording token usage for only the last attempt. Two attempts have vanished from the totals, so the run appears cheaper than it was. That matters because lowering cost while quality holds is a common goal of iterative tuning. For this kind of runner, `/claude-api hillclimb` requires making sure that retry attempts show up in the eval's cost accounting before the improvement loop relies on it.